**I'm writing Go and can't find `initial_events` on the Claude Managed Agents session create call. What's it called, and can I load 80 messages into it?**

In Go and C# the field is `InitialEvents`. Java and PHP call it `initialEvents`, and Python uses `initial_events`. Eighty is too many: the array accepts at most 50 events.

The field is an optional part of session creation in Claude Managed Agents (beta). It holds events that are sent to the session as it's created, and they are processed in the order you list them. Only two event types are allowed: `user.message` and `user.define_outcome`. Every other event type is refused in this array.